After an incident is resolved, a team may want a written account of what happened, why, and who will follow up. A reconstructed timeline, a 5 whys root cause analysis and a list of action items with named owners, gathered in a blameless document, are the outputs of the fourth phase of the incident-response skill. That phase is called Postmortem, and the skill belongs to the Engineering plugin in Anthropic's anthropics/knowledge-work-plugins repository.